`Cannot switch renderers while work is running in the background` is the Claude Code message for a `/tui` command issued while background work, such as a background shell or a subagent, is still active. Switching renderers restarts the process, and that restart would abandon the work, so Claude Code doesn't switch. Either wait until the work finishes or stop it with `/tasks`. Afterward, run `/tui fullscreen` or `/tui default` again.